**Inputs to the hill-climbing analyzer subagent**

The analyzer subagent proposes the next change when hill-climbing a Claude-powered app against an eval. Along with train-split trace files, it receives:

- the train rows of `results.jsonl`, showing every metric's per-case score
- the train rows of `trajectory/scores.tsv`, showing how each case moved across every prior round
- the current version of the artifact being iterated on
- the scope and off-limits list
- the metric this round targets

On round 1 the target is the goal set at the start, together with the guardrail metrics that must hold.